The detectors in the `fraud-detection` skill (anthropics/healthcare) cite against `data-cache/reference/<quarter>/reference.duckdb`. That file is seeded only on the first run or for a new quarter, and the step is skipped if it already exists. Seeding fetches about 34 sources:

```bash
node "${CLAUDE_PLUGIN_ROOT}/skills/fraud-detection/scripts/fetch-reference.js" 2026q3
node "${CLAUDE_PLUGIN_ROOT}/skills/fraud-detection/scripts/fetch-enrichment.js"
```

Policy PDFs such as the NCCI manual and MLN articles become `reference/<q>/policy/*.txt` for grep, and everything keyed goes into `reference.duckdb`. If a fetch fails or a table is missing, `REFERENCE-DATA.md` lists source URLs and recovery.